**If I pull events from a privileged memo into a chronology and then share it, privilege is automatically waived. Is that what claude-for-legal says?**

It does not go that far. The claude-for-legal `/chronology` skill warns that extracting content from a privileged document into a chronology that is later shared can *risk* waiver. Whether that risk materializes depends, in the skill's account, on who receives the chronology and under what doctrine, and it notes that common-interest, joint-defense, Kovel and work-product protections may apply. The skill calls waiver analysis fact-specific and says to get counsel sign-off before distributing the chronology.